Before an organization can run the Claude Managed Agents server on its own infrastructure, someone has to ask for access. The contact for that is the organization's Anthropic account team, which handles requests for self-hosted Claude Managed Agents. A developer whose Claude Console organization has been granted access already signs in to the Console and selects that organization.